An admin who runs into trouble connecting OneLogin to Claude for single sign-on should gather two items before asking for help. One is a screenshot of the SAML configuration, and the other is the company's OneLogin domain. Both go in the message to Claude's Support team, whether the organization is on a Team plan, on an Enterprise plan, or is a Console organization with a parent organization.